Devraj, a backend engineer, has Anthropic's `anthropics/agent-sdk-workshop` repository open on his laptop. His manager asked him to try the exercise about preparing salespeople for contract renewals, and he has been hunting through folders for a script to launch by hand.

The exercise he wants is the Account Intelligence breakout, which builds an agent that briefs an account executive before a renewal call. It starts with a single command that passes the breakout's name to the `workshop` launcher:

```bash
./workshop breakout account-intelligence
```

The name is lowercase with a hyphen: `account-intelligence`. With the breakout running, Devraj can try its default test prompt, "Brief me on Pelledryn Data Sciences (A-2201) before Friday's renewal call", which asks about one of the four mock accounts supplied with the exercise.